A spreadsheet maintained by hand at a regional newspaper chain tries to track where Anthropic staff access is being recorded. Its author pieced it together from old chat messages about who encrypted which workspace, and two rows contradict each other. The workspaces host internal archive-tagging and headline tools on Claude Platform on AWS.

The feature being tracked is Access Transparency, which records Anthropic personnel access to the data it covers. For a customer using Enterprise Frontier Safeguards (EFS, in beta), the way to find out which organizations and workspaces have it is to ask the Anthropic account team.

The answer can differ between workspaces, because on Claude Platform on AWS Access Transparency turns on for one workspace at a time, when EFS is turned on for it or a customer-managed key is attached. Rows confirmed as on will stay on, since it can't be turned off.